To plan training sessions, a glass manufacturer's developer wants a sign-up tool that knows who is in each Claude Enterprise group and who belongs to the organization at all. He assumes that people count as organization data and asks for a credential with only that permission.

In Claude's Compliance API, people sit under a different scope. A Compliance Access Key, the `sk-ant-api01-...` credential created in claude.ai, with `read:compliance_org_data` reads organization metadata: names, types, roles and groups. It does not return user listings or group membership. Both of those require `read:compliance_user_data`.

The tool therefore needs `read:compliance_user_data`, selected when the key is created, because scopes cannot be changed later. That scope is broad: it also reads every chat, file, project and session transcript in the organizations that the key covers. Store the key in a secrets manager.